A home-repair quoting service reaches Claude through Claude Models on Google Cloud (Anthropic managed), and its config file stores a base URL with the workspace in it. The developer is about to reuse that value for a new script that retrieves the cases Anthropic sends to the team.

The script needs a different value. The Safety Cases API, in beta on Claude Models on Google Cloud (Anthropic managed), uses the base URL without the workspace. The API's path is appended to that URL. To list Safety Cases, the path is:

```
/v1/compliance/review/cases
```

Authentication uses the service's Google Cloud credentials, and each request includes the `anthropic-version` header. A second config entry that holds the base URL without the workspace keeps these calls separate from the ones that use the existing value.